**Q: Writing summaries costs tokens too, so isn't skipping compaction the cheaper route for a long Claude Haiku 5.5 chat?**

It was the most expensive option in Anthropic's October 21, 2026 test of Messages API compaction at a token threshold. Sessions on Claude Haiku 5.5 had 45 requests with 10,000-token user turns and one-word assistant turns, at the default `medium` effort with the 5-minute cache. The trigger is the prompt size at which the conversation is summarized. Costs are at list prices:

| Trigger | Cost per session |
| --- | --- |
| No compaction | $0.729 USD |
| 150,000 (default) | $0.272 USD |
| 90,000 | $0.082 USD |
| 50,000 (lowest allowed) | $0.075 USD |

Each setting ran three sessions. The summaries were short, 184 to 640 output tokens, because the text was filler.